The session runner built inline into the Claude Console starts a test session for a Claude Managed Agents (beta) agent directly after the agent has been configured. Its value is speed: it is the fastest way to check that the system prompt and the tool selection produce the behavior the developer expects. The test begins on the configuration page itself.